**One framework for Zoom auth, webhooks and API calls**

A server-side Zoom integration can involve auth handling, receiving webhooks and calling APIs. According to the Zoom plugin's `zoom-general` skill, in Anthropic's knowledge-work-plugins repository, one Node.js framework packages all three, supplying Zoom auth handling, webhook receivers and typed wrappers for the API. Its name is Rivet SDK, and server-side projects built with it are routed to the plugin's `rivet-sdk` skill.